**I'm porting a token counter from TypeScript to the Python Claude Agent SDK. My old code read `message.message.usage` and `message.message.id`. Do the same paths work in Python?**

No, Python drops a layer. In the Python Agent SDK, an assistant message is an `AssistantMessage` dataclass, and the per-step data sits right on it instead of inside a nested message object. A step here means a single request/response cycle in a `query()` call.

```python
step_id = message.message_id
step_usage = message.usage
```

So `message.message.usage` becomes `message.usage`, and `message.message.id` becomes `message.message_id`. The data is the same as in TypeScript, with token counts `input_tokens` and `output_tokens`. Your deduplication logic should carry over too, since messages from one multi-tool turn share an ID.